**Was there a way to get our data out of the legacy Workbench before it closed?**

*Writing a retro. A colleague claims everything migrated automatically and another says no export was offered.*

Neither account matches the July 17, 2026 notice. It announced that the legacy Workbench in the Claude Console, at platform.claude.com/workbench, was being sunset, with access ending on August 17, 2026. Saved prompts, variables, and evals were not supported in the updated Workbench at platform.claude.com/playground, which rules out the first claim. Export was offered in two places: from the banner and under **Organizational Settings**, where users could pull any data they wanted to keep. On August 18, 2026, Workbench was renamed playground.